**I'd like MCP tools to be marked as trusted or sensitive. Is the annotation design decided by the security people or by someone else?**

The Model Context Protocol (MCP) tool annotation model itself belongs to the Tool Annotations Interest Group. Designing annotations is out of scope for the MCP Security Interest Group, whose part is to provide security requirements as input. Your particular idea touches both groups, though. Trust and sensitivity annotations are the subject of the proposal SEP-1913, and they span the Tool Annotations IG and the Security IG. The proposal is pull request 1913 in the `modelcontextprotocol/modelcontextprotocol` repository on GitHub: https://github.com/modelcontextprotocol/modelcontextprotocol/pull/1913.